**Worked example: from Claude Team to self-serve Enterprise, paying by bank transfer**

A design agency on the Claude Team plan decides to upgrade to self-serve Claude Enterprise, the form of the plan that is purchased online. Its finance lead prefers ACH bank transfers to cards.

During the upgrade, the admin finds that payment is by credit card. A brand-new self-serve organization could have chosen ACH, credit card, or debit card at creation, but an organization arriving from Team starts on a credit card. The admin completes the upgrade with the company card.

Once the upgrade is done, the admin opens **Organization settings > Billing** and changes the payment method to ACH. The same page allows a switch among ACH, credit card, and debit card at any later time.

The finance lead now handles payments differently, because ACH is a push-based method. The agency starts the transfer itself, in its bank's interface, and directs the funds to Anthropic's virtual bank account number, abbreviated VBAN.

A month later, five new designers join and the admin increases the seat count by five. Anthropic generates an invoice for those five seats, and the designers' seats are usable right away.

The admin then tries to set up auto-reload for credits, the prepaid funds that cover usage on self-serve plans. Auto-reload isn't available with ACH payments. It can be set up by adding a credit card to the account.